**I'm new to this. Our Mac users open the Claude Office add-in in Outlook and get a dialog saying "Tag: 9n156". We're a US Government cloud tenant, and I registered our app in the regular commercial portal. Could that be the cause?**

Very likely, yes. `Tag: 9n156` on Outlook for Mac means the host's auth broker can't complete. The Entra app guide in Anthropic's claude-for-msft-365-install plugin says the cause is almost always a sovereign-cloud account hitting an app registered in the commercial cloud. Apps don't replicate across Microsoft's national clouds.

The fix has two parts. Register the app in `portal.azure.us`, the US Gov portal, and set the `graph_cloud` key in the add-in manifest, for example:

```
graph_cloud=us-gov-high
```

A DoD tenant uses `us-gov-dod` instead.